**A non-breaking route to immediate results for MCP tasks**

One proposal for MCP tasks set two preconditions before a server could answer a task-augmented request with a regular result: tasks had to be supported, and the client had to support immediate task results. It looked like the better option at the time, since it implied no breaking changes on top of the initial tasks specification. The design that prevailed was more radical, allowing unsolicited tasks, meaning asynchronous handles created at the server's discretion. That decision is recorded in SEP-2663, the Tasks Extension proposal created 2026-04-27, which is Final and omits later protocol changes.